**Where a desktop extension works**

A desktop extension, also called a local connector, runs a Model Context Protocol (MCP) server on your own computer so that Claude can use it. It works in the Claude desktop app, and you need to be signed in to claude.ai there. It is the local alternative to a custom connector, which reaches a remote MCP server by its URL.